**The `disallowed-tools` field**

`disallowed-tools` is a Claude Code frontmatter field for Agent Skills, set in SKILL.md. It removes the tools you list from the set Claude can use while the skill is active. The field is separate from `allowed-tools` and works in the opposite direction: `allowed-tools` only pre-approves tools so they run without a permission prompt, and it does not limit Claude to the tools it names.